The cold-start-interview skill of the ai-governance-legal plugin, in anthropics/claude-for-legal, contains a closing step that applies only if the company has a privacy plugin configured. In that case Claude notes the overlap with the company's privacy practice: PIAs, the assessments on the privacy side, and AI impact assessments often cover the same ground. Claude also says that once both plugins are calibrated, it can flag when a use case needs both.